**A new routine that had nothing connected**

Chloe runs a small online shop and uses Claude Code in her browser. During a conversation she asked Claude to turn a task into a recurring job. It confirmed, and only later did she notice that the job had no links to her other services.

The Claude Code 2.1.268 release notes (September 10, 2026) improved this case in Claude Code on the web. When a routine is created from a conversation and the new routine has no connectors, the links to outside services, Claude began saying so and explaining how to add them instead of only confirming the routine.

Chloe still asks for the routine in the conversation as before. She then reads Claude's reply: if it reports that the routine has no connectors, she follows the explanation to add the ones her task needs.